**`gitDiff` in the `Edit` tool's output (Python Agent SDK)**

`gitDiff` is an optional git diff summary for the edited file, returned by the `Edit` tool in the Claude Agent SDK for Python. It contains `filename`, a `status` of `"modified"` or `"added"`, the integers `additions`, `deletions` and `changes`, and a `patch` string. `repository` gives the GitHub owner/repo when that is available.

```python
"gitDiff": {
    "filename": str,
    "status": "modified" | "added",
    "additions": int,
    "deletions": int,
    "changes": int,
    "patch": str,
    "repository": str | None,
} | None,
```